**The two causes of `end_turn`**

`end_turn` is the stop reason that a thread carries in two situations in a Claude Managed Agents session with async tools, a beta feature. In the first, the agent is waiting, no script is open, and nothing is left for the agent to read. In the second, you interrupt the agent. In either case the thread goes idle.